A head of litigation has ten minutes before a call and wants a short account of a new patent dispute: what each side says and what the company means to do. The initial posture step, the last in the `/matter-intake` skill of the litigation-legal plugin (anthropics/claude-for-legal), produces that account as a one-paragraph theory.

The paragraph answers three questions: "What's our story?", "What's theirs?" and "What's the pivot fact?" It then sets an initial posture, chosen from four values:

`fight | settle | investigate | wait`

The paragraph is written under Initial theory in the matter's `matter.md` file. There it is tagged as a working hypothesis, to be confirmed with outside counsel before any filing or material communication that assumes its framing.